**Three causes of `invalid_scope`**

`invalid_scope` has three triggers at the token and pushed authorization request (PAR) endpoints of Claude Platform OAuth (beta):

- Your app isn't allowed the scope.
- A refresh of a billing connection included a `scope` parameter.
- `billing:attribution`, the scope that lets you bill a customer's Claude organization for Claude API requests the customer directs you to make, was removed from your app.

The third trigger has a side effect: a code exchange that meets it also uses up the authorization code.